"If an AI agent can edit our site, how do I stop something off-brand from going live, and how do I find out what changed?" The question comes from a brand manager at a museum, whose web pages are already edited by a dozen colleagues.

Webflow's answer is a set of agent controls. Teams can set four things: roles, approvals, page branches, and staging. Webflow's listing on the Claude Marketplace, under "Build confidently with agent controls," says these keep updates from humans and agents on-brand, so the controls apply to her colleagues as well as to agents. The listing also says every change is traceable in the audit log, which is the record of changes made to the site. She would set the four controls to govern updates and check the audit log to trace any particular change.